One retry rule covers every server-side failure in a freight airline's reporting service, and its developer wonders when a recurring failure on a single Claude Enterprise organization deserves a support request.

The Compliance API Security posture endpoint (`GET /v1/compliance/organizations/{organization_id}/security_posture`) distinguishes two cases, and `error.details.error_code` tells them apart. A 503 `overloaded_error` whose `error_code` is `posture_evaluation_failed` means that the result could not be produced. The service should wait for `retry-after` and then retry. If that error recurs for one organization on later runs, the team contacts Anthropic support once.

A 503 with no `error_code`, or a 504 `timeout_error`, is a temporary failure. Those are retried with exponential backoff, meaning progressively longer waits between attempts. Recording the organization and the `error_code` on each failed run makes a recurring `posture_evaluation_failed` visible.